When a Claude Enterprise organization can't yet use the beta feature that applies brand colors, typography, components, and layouts to new designs, the default setting is one thing to check: Enterprise plans start with it off. An owner enables it under Organization settings > Artifacts, where the option is named Design systems. Pro, Max, and Team plans get the same beta already turned on. Standalone Claude Design, reached at claude.ai/design, is controlled by a separate setting of its own.